**What's a sensible output limit for strict tool calls on Claude Sonnet 5.6? Go SDK, if it matters.**

Estimate the output that you expect, thinking included, and allow about twice that amount. With strict tool use or structured outputs, a Claude Sonnet 5.6 response can consume more output tokens than it returns, so the size of the visible JSON understates what the request needs.

In Go and C# the field is `MaxTokens`, in Java and PHP it is `maxTokens`, and in the raw request it is `max_tokens`. Thinking counts toward that limit, and a response can stop with `stop_reason: "max_tokens"` before any text appears.